Fixing logic bugs directly and iterating on a generated UI by sharing app screenshots were described as upcoming abilities for users of the no-code platform Bubble. The first depended on connecting the company's app debugging tools with Claude, and the second was an example of the multi-modal features being added. Both were in progress when Anthropic's Bubble case study was written.